**Whole display or one rectangle?**

Your desktop environment returns two kinds of image to Claude. One shows everything on the display and needs no parameters, so its input is `{}`. The other shows a single rectangle, captured at full resolution, then fitted inside the normal screenshot dimensions without distorting its aspect ratio. Four numbers define that rectangle: `[x0, y0, x1, y1]`, top-left corner first and bottom-right corner second, passed as `region`. In the Claude API toolset `computer_toolset_20260801`, the whole-display capture is `screenshot` and the rectangle capture is `zoom`.